**What is the Auxi plugin in the Claude marketplace, and what do I actually get with it?**

Auxi is a plugin for working on PowerPoint presentations from Claude through auxi. It has two parts. One is the auxi connector, through which Claude reaches auxi's tools. The other is a skill, itself named "auxi", that teaches Claude which of those tools answers which request. The listing sums up the package as "the auxi connector plus a skill that teaches Claude which tool answers which request." Most of the tools also depend on the auxi add-in running in PowerPoint.